# Timeline: Claude Dashboards, Claude Motion, and the move of Claude Design

Anthropic's announcement of October 8, 2026 launched two products and set dates for several existing ones.

**September 16.** Claude Design, which began as a standalone site at claude.ai/design, started working inside every Claude conversation as well. There it can use the user's context, files, and connectors.

**October 8, 2026.** Three changes were announced on this day.

- Two products entered beta. Claude Dashboards, which turns company data into a dashboard that stays current, became available on paid plans. Claude Motion, which turns ideas into animated explainers, became available on Team and Enterprise plans.
- Claude Docs, Slides, and Design left beta and became available on every plan, including Free. Anthropic reported that people had made more than 45 million docs, decks, and designs in Claude since these tools were introduced in every conversation.
- Anthropic said it is folding the standalone Design site into Claude, because running two versions slows down fixes for both.

**October 15.** For Enterprise organizations, Docs, Slides, and Design were scheduled to turn on by default, with admins free to enable them sooner. Dashboards and Motion follow a different rule: they are off by default, and an Enterprise admin can turn them on in Organization settings > Artifacts.

**December 14.** The standalone site stays at claude.ai/design until this date. Projects keep working there until it closes. Chats with Claude and comments on projects stay in the standalone version and won't be available afterward, so Anthropic advises saving them. Public links to standalone projects stop working at the same point.